**Claude Fable 5 and Mythos 5 next to Opus 5 and Mythos Preview**

Claude Fable 5 and Claude Mythos 5 can use thinking blocks (reasoning sent back from earlier turns) from Claude Opus 5, although Opus 5 can't use theirs in return. The two also hold a unique role for Claude Mythos Preview: no other switch target keeps its reasoning. A move from Mythos Preview to a later release, Claude Fable 5.1 and Claude Fable 5.2 included, means that the new model answers without those blocks.